An administrator at an airline's crew-scheduling group must make a private identity provider advertise tunnel addresses to Claude, but she isn't sure which well-known file to change.

She is publishing split metadata for an MCP tunnel in Claude Enterprise, where the OAuth documents give browsers one hostname and Claude a tunnel hostname. The authorization server's file depends on what it publishes and on the new `issuer`:

- Normally, edit `/.well-known/oauth-authorization-server`.
- When `/.well-known/openid-configuration` is the only document the server publishes, edit that one.
- When the new `issuer` includes a path, such as `/realms/example`, edit `/.well-known/oauth-authorization-server/realms/example`.

Her new `issuer` carries such a path, so the third case applies. The authorization server needs its tunnel route before this edit, and the MCP server's `/.well-known/oauth-protected-resource` document needs its own change afterwards.